**An advisor thread terminated, and so did the threads from a workflow run, though I never archived anything. Can I still send them input?**

No. In Claude Managed Agents (beta), `session.thread_status_terminated` means that the thread terminated and accepts no further input.

Neither case requires an action from you. An advisor thread terminates when its consultation ends, and the server archives a workflow run's threads itself, so you can see the event without having archived a thread.

The same event also appears in other situations, for example when any thread is archived or when it hits an unrecoverable error. Because the causes include both ordinary endings and failures, the event type tells you that the thread is closed to input, not that something went wrong.